# Interview practice: handling multi-call turns in browser use

*A candidate is asked about Claude's browser use tool (`browser_toolset_20260801`) on the Messages API, with `claude-opus-4-8` as the model.*

**The response holds three `tool_use` blocks: a click on `ref_3`, `type` with `{"text": "install"}`, and `key` with `{"text": "Enter"}`. Would you run them concurrently?**
No. This is a batch action. It borrows the response shape of parallel tool use, but the blocks execute in sequence and execution ends at the first failure.

**All three succeed. What goes back?**
Three `tool_result` blocks inside the next `user` message, each with `toolset_name`. Brief acknowledgments like `Clicked element ref_3.` will do.

**Now the click fails.**
The count stays at three. The click's result carries my own description of the error. Typing and Enter never run, and each is answered like this:

```json
{
  "type": "tool_result",
  "tool_use_id": "toolu_01Ez4kLb1nQ2vXo8sJ9pWm3c",
  "toolset_name": "browser",
  "is_error": true,
  "content": "Not executed: an earlier action in this turn failed."
}
```

That sentence must match exactly, so the reply has one error result and two halt results.

**We have computer use code already. Can you reuse its batch handling?**
Most of it. The contract carries over, including one result per call in the following `user` message. Two parts change: the halt text, and the rules for what a successful result's `content` holds.

**What if our executor can do just one call per round trip?**
Then I set `disable_parallel_tool_use` to `true` within `tool_choice`. `claude-opus-4-8` returns no more than one member call each turn, and the three-step search is spread over more round trips.